**Which organization settings rule out connector submission in the Claude Console?**

*Q: A colleague said that some account-level settings stop you from submitting a connector for the "Continue with Claude" dialog box. Which ones did she mean?*

She meant data settings on your Claude Console organization. Zero data retention, HIPAA readiness and a customer-managed encryption key are three examples, and they aren't necessarily the only ones. With such a setting in place, you can't submit connectors in the Console for sign-up from your connector, the feature that offers **Continue with Claude** to people who add your connector in Claude. Contact Anthropic support instead. The feature is part of signing in with Claude, a Beta Service, so its behavior can change during the beta.